Infobip Message, which sends SMS, RCS, MMS, and Viber messages through Infobip in Claude, is described in its Claude Marketplace listing as built for "straightforward notification and alerting use cases." The listing gives four examples: order confirmations, delivery updates, appointment reminders, and one-off customer notices. It says the fit is for situations where the user wants simple, reliable delivery without managing channel-specific logic.